**Q:** My understanding is that a page should have a single H1 that stays close to the title tag. Does the SEO guidance in Anthropic's marketing plugin agree?

**A:** It does. The on-page SEO checklist in the plugin's `content-creation` skill, published in Anthropic's knowledge-work-plugins repository, calls for one H1 (the top-level heading) per page, and that H1 should match or closely reflect the title tag. Lower-level H2 and H3 headings should be descriptive and include secondary keywords where that is natural; the skill suggests 2-3 secondary keywords per piece alongside one primary keyword. Image alt text should be descriptive too, and it includes a keyword where one is relevant.